**Q: I never know how much to write when describing a tool on an MCP server. Does Anthropic's mcp-builder skill say what belongs in there?**

It does. For MCP (Model Context Protocol) servers, the mcp-builder skill in the anthropics/skills GitHub repository names three things that each tool's description should contain:

1. a concise summary of the tool's functionality
2. parameter descriptions
3. the return type schema

On length, the word the skill uses for the summary is "concise", and its planning phase likewise says that agents benefit from concise tool descriptions. The topic comes back in Phase 3 (Review and Test), where clear tool descriptions are one of the items in the code quality review.